An access token that Okta issues to a service app through `client_credentials` names the app in its `sub` claim, using the Client ID, and names the authorization server in `iss`, using the issuer URL. Claude API Workload Identity Federation uses the first of these claims to pick out a specific app. An app with Client ID `0oa1b2c3d4e5f6g7h8i9` is matched by placing that ID in the federation rule, as `"subject_prefix": "0oa1b2c3d4e5f6g7h8i9"` inside the `match` object.